**Q: Instacart plugin for Claude: which tools does it expose?**

Two. The Instacart plugin's listing in the Claude marketplace has a heading called "Tools," and under it appear these names:

```
cart
search_products
```

The first is `cart` and the second is `search_products`. Both are written in lowercase, and `search_products` joins its two words with an underscore. The listing gives the tools by name only. What the plugin as a whole is for appears separately in its description, which says that it can "Find nearby stores, check product availability, turn meal ideas and recipes into groceries delivered."